A customer sends a phone photo of a print with no dimensions in text. Beatriz, a junior estimator, expects the usual bore tolerance to be filled in so the quote can move along.

Anthropic's claude-for-manufacturing plugin forbids that. Its intake form contract says: "Never infer a tolerance from a drawing." Where a drawing is an image with no dimensions in text, what is visible is extracted and the line is marked for human review.

Every entry in `specs` must also carry a `source_ref`, saying where the value came from, and a `reading_basis`, saying how it was read. An entry lacking either is not permitted. A valid one looks like this:

```yaml
- { characteristic: "flange thickness", nominal: "0.250 in", tolerance: "±0.005 in", reading_basis: general_note, source_ref: "4471-B-drawing.pdf:p2, view B, zone B2; general note 1" }
```